When was it added, when did it last change, and when was it last used? A Bundle credential returned by the beta Claude Tag API (Claude Enterprise organizations only) answers each question with an RFC 3339 timestamp. The usage answer needs care: it is `null` before any use and may lag, so a more recent use can be missing. That value is `last_used_at`, while the addition time is `created_at` and the change time is `updated_at`.